Lucas is loading Anthropic's flagged-message cases into a tracker. His parser expects timestamps as numbers and rejects every record. In a response from List Review Cases (`GET /v1/compliance/review/cases`), a beta Claude API endpoint, both timestamps on a case are strings in date-time format:

```json
"created_at": "2019-12-27T18:11:19.117Z",
"updated_at": "2019-12-27T18:11:19.117Z"
```

He should parse them as date-time strings. `created_at` is when Anthropic sent the case, and the time to respond starts there. `updated_at` is when the case last changed, which happens when Anthropic sends the case, when the case closes, and when Anthropic sends a notice about it. To keep the tracker in sync, Lucas stores the largest `updated_at` he has read and sends it back as `updated_at[gte]`, sorted by `updated_at` ascending, matching results by `id`.